**Data modeling note: customers, profiles and connections**

An app built on linked billing in Claude Platform OAuth (beta) benefits from a data model that mirrors the platform's rule. A *connection* ties a customer's Claude organization to one of the app's user profiles, and the relationship is one-to-one at any moment: one connection per organization for the app, one per profile. Breaking the rule from either side yields `user_profile_already_linked`, with no new connection.

**Record which profiles belong to which customer.** The error won't name the profile that holds a connection. Its `error_description` says only which side is taken, starting either `This organization already has an active connection` or `This user profile already has an active connection`. In the first case the developer searches platform.claude.com/customers/user-profiles for another profile of the same customer marked **Linked**, which is easier when the app knows all of that customer's profiles.

**Don't plan to look up a profile's organization.** Anthropic doesn't show which organization a profile is linked to. After finding a **Linked** profile, the developer confirms with the customer that the organization is theirs. Two paths follow: bill through that profile, or unlink it and have the customer approve again with the refused one.

**Keep unlinking out of automatic retries.** A job that clears the conflict by unlinking would also stop billing for that profile's customer. When the description names the user profile as the taken side, the person may only be signed in to an account that can't approve for the linked organization. The first step is asking whether the customer wants to move to another organization, so the model needs a state for "waiting on the customer's answer."